**`organization_plugin_id` in Get Plugin Usage**

`organization_plugin_id` is a string-or-null field on rows from the Claude API's Get Plugin Usage endpoint (`/v1/organizations/analytics/plugins`). It holds the ID of the organization's own plugin that matches the row, which is the same ID that the Plugins API uses. The value is null when nothing matches or when the ID is unknown. One caution applies: the usage reported for this ID may include other plugins that have the same name.